A company selling a sales-coaching assistant deploys it on whichever cloud each customer prefers. Its engineers want one way to have outdated thinking blocks dropped rather than rejected when a conversation's earlier content has changed, and they need to know where that works.

The control is `thinking.block_binding.prefix_mismatch_behavior: "drop_block"`, which recovers from the history-editing 400 ("bound to a different conversation") seen on models such as Claude Opus 5.6 and Claude Fable 5.2. It needs the beta `thinking-binding-controls-2026-08-01`. That beta is available on the Claude API, Claude Platform on AWS, Bedrock, and Vertex. Its availability on Foundry is unconfirmed. For Foundry customers the engineers can use the other recovery: strip the named thinking block and all later ones (every one, if the history holds `role: "system"` messages or two same-role messages in a row) and retry once.